To trace when an admin turned member invites off or on for an organization, look for two separate types in Claude's compliance activity feed (`GET /v1/compliance/activities`). Turning invites off is logged as `org_member_invites_disabled`, and turning them on is logged as `org_member_invites_enabled`. The direction of the change is visible in `type` alone, because these records have no `enabled` boolean. Besides `type`, they hold just `actor`, `id`, `created_at`, `organization_id` and `organization_uuid`.